**Can I pass `latest` to the plugin update call in the Claude Enterprise Plugins API, and maybe fix the description in the same request?**

Both would get a `400`. The update call changes one thing: which version of an organization-owned plugin members are served. Its single field is `served_version_id`, and that field is required. In the Anthropic Python SDK, with an Enterprise Admin API key that has `write:plugins`:

```python
client = anthropic.Anthropic()

plugin = client.organization.plugins.update(
    "plugin_01Hq3vX8kZcN2mB7pR4tY9wL",
    served_version_id="pluginver_01Jd5sK2nQ8wE4rT6yU1iO3p",
)
```

A `400` comes back when the body leaves out `served_version_id`, sets it to `null`, or carries an extra field. The same happens when the value is `latest` or is missing the `pluginver_` prefix. On the wire, the body should be exactly `{"served_version_id": "pluginver_..."}`.